**Q: I came across something called Jedox in the Claude marketplace and I'm new to finance tooling. What is it, and what does adding it actually do?**

Jedox is listed in the Claude marketplace as a plugin, and its job is to connect Claude to Jedox, a software product for FP&A (financial planning and analysis) and performance management that the listing calls AI-driven. The listing's short tagline reads "Adaptable AI-driven FP&A and performance management software," and its longer description goes further, calling Jedox "the most adaptable AI-driven FP&A and performance management software." That superlative is the listing's own wording about the product. The page carries an "Add to Claude" link for adding the plugin.